Before letting her team rely on Claude to sort incoming complaints, an operations manager named Dolores wants to know the order in which the work happens, so that she can compare it with her own process.

The ticket-triage skill in the customer-support plugin of anthropics/knowledge-work-plugins, Anthropic's GitHub repository, lays out six steps:

1. Parse the issue.
2. Categorize and prioritize.
3. Check for duplicates and known issues.
4. Determine routing.
5. Generate the triage output.
6. Offer next steps.

Two points of sequence matter for Dolores's comparison. The duplicate and known-issue check sits at step 3, ahead of the routing decision at step 4, so existing tickets and bug reports are looked for before a team is recommended. The workflow also continues past the written assessment, since step 6 has Claude offer follow-up work such as drafting a full response.